Two AWS-related offerings need different answers to the question of how long a Claude prompt must be to get cached. Claude Platform on AWS uses the same per-model minimum as the Claude API, Claude in Microsoft Foundry and Claude Models on Google Cloud (Google managed). The other offering is operated by AWS and has its own prompt caching documentation, which is the place to look up minimums, what happens on failure and how usage fields are named. That offering is Amazon Bedrock (`bedrock-mantle`).